# Worked Example: Tracing One Account Through the Analyst Handoff

The file `skills/prospect-intake/templates/analyst-handoff-template.md` in the GitHub repository anthropics/claude-for-financial-advisors is the analyst handoff template for the prospect-intake skill of Claude for Financial Advisors. It is an internal document, written for the analyst team that builds the full proposal for a prospect.

Suppose a prospect has two accounts and supplies a statement for each. The Per-Account Line Items section then contains two blocks, because the block repeats for every account. Each one names the account type/registration and the custodian/provider, gives the statement/export date, and states restrictions. If the first account has a vesting rule, that rule goes in the Restrictions field, as in-service withdrawal rules would. If the second account shows nothing of the kind, the field reads "none noted". A holdings table follows in each block, with the columns Holding, Shares/Units, Value, Cost Basis and Fees.

Now suppose three figures for the first account reached the handoff by different routes. The Inferred vs. Read section has a two-column table, Figure and Source, where a figure is an account, a holding or a value. Its template row reads:

```markdown
| Figure | Source |
|---|---|
| [account/holding/value] | [read off file — cite file] / [from [tool]'s record of the [date] conversation] / [inferred — explain how] |
```

A share quantity printed on the statement is marked as read off the file, with that file cited. A value that appears in a tool's record of a conversation is attributed to that tool, with the conversation's date. A figure that was worked out from other information is marked as inferred, with an explanation of how it was reached.